**Let members add their own connectors**, **Member-added connectors**, and **Blocked connectors** are the three Claude for Government settings to check when a plugin's MCP server does not start or does not connect. A plugin is a package that changes how Claude works, and it can declare MCP servers of its own. Claude Desktop can run a local server of this kind on the member's machine, and it can also connect to a remote one.